**Questions Sponsors Ask About an Enterprise Agent Build**

The answers come from the playbook of Anthropic's forward deployed engineering (FDE) team, a Notes from the Field article by Abby Sticha dated December 7, 2026.

*What is the agent's value measured against?*
The FDE team recommends recording baseline metrics during discovery: volume, cycle time, error rate, and the team's own quality measure. These form the use case's value baseline.

*What will business experts do in discovery?*
They join engineers in a series of deep-dive sessions, where the workflow is observed end to end and every step is captured with its systems and tools.

*Does the agent have to run on Anthropic's infrastructure?*
No. Anthropic can host the runtime and infrastructure through Claude Managed Agents, in public beta at the article's date, and so can a third-party provider or the company itself. Self-hosted Claude Managed Agents keeps the managed harness while the agent runs on premises.

*How do teams pick among those hosts?*
In the FDE team's experience they usually look to existing constraints rather than the agent: where data can go, what the platform team already operates, and who maintains the agent after handover. The amount of infrastructure they want to manage, and are able to manage, also counts.

*What does the build involve?*
Phase 3, "Build, evaluate, and prove it in production," typically has five steps. The team builds a prototype, creates evals defining what good looks like, hillclimbs the agent (improves it against those evals), sets up production, and runs production shadow mode, in which the agent works alongside the team doing the job today.

*Are those steps strictly sequential?*
They overlap in practice, with evals added and hillclimbing continuing through shadow mode, though the FDE team finds it useful to start them in that order.